A dishwasher-and-dryer troubleshooting bot on the Claude API has eval cases tagged by appliance type. Its developer is about to hillclimb, letting an analyzer read results and propose fixes each round, and has to decide which cases the analyzer sees (train) and which stay held out (test). His first instinct is to sort by score.

The split must instead be drawn at random and stratified by `tags[0]`, each case's first tag, here the appliance type. It is never chosen by baseline score. The goal is that train and test represent the same population, so a gain on one says something about the other. This does not stop the work from targeting weak spots: the analyzer can still focus on the failures inside the train slice. At baseline he confirms that train and test means agree within noise.